**Your own summary as the start of a new thread**

A summary written in your code is the most widely available way to compact a conversation on Claude message threads (beta). Threads are append-only, so earlier turns can't be swapped for a shorter version in place. Put the summary in an ordinary message and send it in a new create request together with `system` and `tools`:

```json
"thread": {"type": "create"}
```

No beta header beyond the one for threads, `message-threads-2026-08-12`, is required, and the method works on each model and platform where threads are supported.